**Where values like `ttl_expired_5m` appear in Claude Code status line data**

Strings such as `ttl_expired_5m`, `likely_server_side`, `tools_changed`, and `system_prompt_changed` are cause names that Claude Code assigns to a prompt cache miss, meaning a request that re-processed already cached content. These four are examples, so other names may turn up. A status line script, the program whose output fills the bar at the bottom of Claude Code, receives at least one such name and possibly several for a diagnosed miss. They arrive in `prompt_cache.last_miss_cause.causes`, an array available in Claude Code v2.1.260 and later.